**Migration guide: from `ANTHROPIC_AUTH_TOKEN` to a credentials file**

Suppose a sandbox currently gets a customer's token through `ANTHROPIC_AUTH_TOKEN`. The customer is linked through Linked billing (Claude Platform OAuth, in beta), and the OAuth access token bills only them and lasts at most 1 hour. A configuration profile offers another route: the Anthropic SDK, Claude Code and the Claude Agent SDK can all read the token from a credentials file, and the SDK picks up each new token without a restart.

**1. Declare the profile.** Create a configuration directory, here `/agent-config`, and add `configs/customer.json`:

```json
{
  "version": "1.0",
  "authentication": {
    "type": "user_oauth"
  }
}
```

Add no `client_id`. With one, the SDK expects the file to hold a refresh token and does the refreshing itself.

**2. Move the token into a file.** Put `credentials/customer.json` in the same directory, so that `credentials` is a sibling of `configs`:

```json
{
  "type": "oauth_token",
  "access_token": "sk-ant-oat01-...",
  "expires_at": 1793635200
}
```

`expires_at` is the moment the token expires, in Unix seconds. Your back end writes this file before the agent starts and again right after every refresh.

**3. Select the profile and retire the variable.**

```bash
export ANTHROPIC_CONFIG_DIR=/agent-config
export ANTHROPIC_PROFILE=customer
unset ANTHROPIC_AUTH_TOKEN ANTHROPIC_API_KEY CLAUDE_CODE_OAUTH_TOKEN
```

The `unset` line is part of the migration. Any other credential can take precedence over the profile, so a leftover `ANTHROPIC_AUTH_TOKEN` could keep the client on the token it held before. If the agent is Claude Code, remove its `apiKeyHelper` setting too. These names are examples of competing credentials, and the rule covers every other credential in the sandbox.